US dollars are the currency, and US retailers are the scope, when Claude compares prices through Supraise. A user who asks for a product or a gift idea sees items from American stores such as Walmart and Amazon, priced in USD. Both conditions are stated in the marketplace listing for the Claude plugin Shopping by Supraise.